**Why teachers find no connectors in a new district organization**

A teacher who joins a newly created Claude for Teachers organization run by a US K-12 school or district may find that no connectors are available. That is the starting state, because none are turned on by default. The choice of which connectors teachers can reach belongs to the organization's admins. An admin makes that selection in Organization settings, which holds the standard Claude Enterprise admin controls for the organization.